A webinar producer opens her company's Windows app, sees the Zoom meeting interface appear normally, and then never gets into the session. She reports it to the developer, who wants a short list of suspects.

The Zoom plugin's Meeting SDK Windows runbook, in Anthropic's knowledge-work-plugins repository, has an entry for this symptom in its fast decision tree. When the UI loads but cannot join, the likely cause is a wrong role, ZAK or password field, or invalid meeting data. The ZAK is the credential used for host start flows when needed. The developer checks which role the app passed for the producer, whether the ZAK field is right if she was starting as host, whether the password field is correct, and whether meeting data such as `meetingNumber` is valid.